**Doesn't Auto mode in Claude Code Desktop just mean nothing gets checked? That makes me nervous.**

That's a misreading of the name. Auto is one of the permission modes in Claude Code Desktop, the Code tab of the Claude desktop app, and a permission mode sets how much Claude can do without asking for approval. In Auto, a classifier reviews actions in the background and blocks the risky ones instead of asking you.

You can still inspect the results. Claude applies its file changes, and an indicator such as `+12 -1` appears so you can review them in the diff view. If you would sooner approve things personally, Manual mode makes Claude ask before editing files or running commands.